**`thread_already_continued`: a response `id` is single use**

`thread_already_continued` (status 400) enforces a rule of message threads, in beta on the Claude Messages API: each response `id` can be continued once. The remedy is to point the request at the newest response of the thread:

```json
"thread": {"type": "continue", "previous_message_id": "<previous id>"}
```

Here `<previous id>` must be the latest response `id`. If the client never received that response, it replays, meaning it sends the full conversation in a new create request.